Arranging participant videos in a chosen gallery layout is done in a batch in the Zoom Meeting SDK, and the helper for it exists on Windows only. Because of that platform limit, the partner-built Zoom plugin's `video-advanced.md` example compiles the related code conditionally, between `#if defined(WIN32)` and `#endif`. It fetches the helper from the `IMeetingVideoController` (here `videoCtrl`) and stops if the pointer is null. The getter is `GetSetVideoOrderHelper()`, and the helper it returns is `ISetVideoOrderHelper`.

```cpp
#if defined(WIN32)
ISetVideoOrderHelper* orderHelper = videoCtrl->GetSetVideoOrderHelper();
if (!orderHelper) return;
#endif
```